**Self-chat in the Claude Code iMessage channel**

Self-chat means sending a message to yourself in Messages. In the Claude Code iMessage channel, a research preview plugin for macOS, self-chat bypasses access control and needs no setup, so the text reaches Claude in the running session immediately. You can send it from any device signed into your Apple ID. When Claude sends its first reply, macOS raises an Automation prompt asking whether your terminal can control Messages. Click **OK** on that prompt.